The switch to Claude Sonnet 5.6 is a valid point for changing the system prompt or tools when Messages API code starts from Claude Sonnet 5, Sonnet 4.6, Sonnet 4.5, Sonnet 4 or Haiku 4.5. One exception applies: a conversation that already holds blocks from a model with preserved thinking also needs its failing blocks dropped. That is done with the `thinking-binding-controls-2026-08-01` beta header and this thinking configuration, a stopgap because dropping blocks can raise output tokens:

```json
"thinking": {
  "type": "adaptive",
  "block_binding": { "prefix_mismatch_behavior": "drop_block" }
}
```